Stray spaces before or after a standard header value are trimmed, as the HTTP spec prescribes, so they do not cause an MCP (Model Context Protocol) server to report a mismatch with the body. For instance, a request body with `"params": {"name": "foo"}` matches the header `Mcp-Name:  foo `, which has two spaces ahead of the tool name and one after it. Accepting that request is a MUST in the conformance tests of SEP-2243, HTTP Header Standardization for Streamable HTTP Transport, created 2026-02-04. That SEP is Final and does not track later protocol changes.